The `AnthropicFullAccess` managed policy includes both IAM actions that the Claude Console's **Request higher limits** feature needs on Claude Platform on AWS: `aws-external-anthropic:ListAccountRateLimitIncreaseRequests` and `aws-external-anthropic:CreateAccountRateLimitIncreaseRequest`. With any other policy, the other AWS managed policies included, read the policy document and confirm that a statement with `"Resource": "*"` allows each action. A statement limited to workspace ARNs grants neither one, even when it uses a `List*` or `Create*` wildcard.